`~~category` is the placeholder pattern used in the files of the design plugin in Anthropic's knowledge-work-plugins GitHub repository. It stands for whatever tool the user connects in a given category, so the plugin text names a kind of tool where it could have named a product. The plugin's CONNECTORS.md illustrates this with the following placeholder:

```
~~design tool
```

That placeholder might mean Figma, Sketch or any other design tool that has an MCP server, the connector through which a tool is attached to the plugin.